**API credits for Claude Max, Ultra, and Team plans**

Claude Max, Ultra, and Team plans include monthly API credits, a benefit announced on October 7, 2026. The credits recur each month and come as part of those three plans. There is a claiming step, and Anthropic explains how to claim the credits in a guide titled "API credits for Max, Ultra, and Team plans."